Common access patterns on Claude Platform on AWS are covered by policies that AWS has already written. On this platform Anthropic runs the Claude models, while AWS handles authentication and access control through IAM (Identity and Access Management). The prepared IAM policies are called managed policies, and AWS is their provider. Two of the five are named `AnthropicReadOnlyAccess` and `AnthropicInferenceAccess`.